A developer maintains a news digest service that calls Claude whenever fresh articles arrive. She is writing a client-side pacer for those calls and has to choose a model of how the server counts traffic. Without checking, she assumes a simple counter and starts coding around it.

She does not have to guess the mechanism. The Claude API uses a token bucket algorithm for rate limiting. The rate limits that it enforces are the maximum requests per minute (RPM) and tokens per minute (TPM) of the organization's usage tier, a level that is assigned automatically.

The Rate limits page of the Claude documentation, at `https://platform.claude.com/docs/en/api/rate-limits`, gives the detailed information on limits, tiers and the token bucket algorithm. She should design the pacer from that description and take her organization's values from `https://platform.claude.com/spending/rate-limits` in the Claude Console.